A veteran history teacher has avoided AI because he fears that it will end up steering his lessons while he merely approves whatever appears. He wants a way of working in which the decisions stay with him.

The 4D workflow in AI Fluency for K-12 Educators, a Claude Academy course, is built around that arrangement. The four Ds are Delegation, Description, Discernment, and Diligence, and the workflow keeps the educator in the driver's seat in four ways. He decides what AI touches, he shapes how it responds, he evaluates what comes back, and he takes full ownership of the final output. For a unit on local history, that could mean letting AI draft discussion prompts, keeping the choice of readings for himself, checking each prompt, and standing behind the finished handout. The lesson "Tying it all together" shows an educator working this way.